**Q: Our authorization server has no `registration_endpoint`. I was told that means we can't do OAuth with Claude at all. True?**

It isn't. A missing `registration_endpoint` means your server doesn't support Dynamic Client Registration (DCR), the mechanism through which Claude registers itself as an OAuth client. A Claude connector has three ways forward:

- Add DCR support by exposing a `registration_endpoint`.
- Support a Client ID Metadata Document (CIMD) instead. Claude normally picks CIMD only when your metadata advertises both `"client_id_metadata_document_supported": true` and `"none"` in `token_endpoint_auth_methods_supported`.
- Move to `oauth_anthropic_creds`, where you create a client for Claude and Anthropic holds its credentials.

The third route is open only if your listing doesn't use a URL pattern, the option where each customer enters their own server URL.